Each route of a Claude Enterprise MCP tunnel exposes every path on its internal host and port, so each path should require authentication. An endpoint that has to work without authentication is placed according to its kind:

- **OAuth metadata, token, or registration endpoints** may stay open on the route's port.
- **Everything else**, such as health, metrics, or an MCP server that has no sign-in, belongs on a port that has no route.